A lab-inventory product asks new users several onboarding questions. One researcher starts adding its connector in Claude, leaves for lunch in the middle of sign-up, and clicks the allow button an hour later. The server sends her back with an authorization code, and the connection fails.

In connector sign-up with Claude, part of the beta for signing in with Claude, Claude's authorization request lasts 30 minutes. If the authorization server saved that request more than 30 minutes before the redirect, it shouldn't redirect, because Claude refuses it. The server asks the person to connect again from Claude.

To make the check possible, the server saves the current time alongside Claude's request in the browser session when the request arrives, then compares it before redirecting to Claude's `redirect_uri`. The same limit is the reason to keep sign-up steps for a new account short.